**Reading `result`: the vocabulary of a finished workflow run**

In Claude Managed Agents (beta, header `managed-agents-2026-04-01`), an agent with dynamic workflows can start a *workflow run* to handle work made of many pieces. The run's last status event is `workflow_run.status_ended`, and its `result` object is a union keyed on `type`. Examine that key before anything else.

- `completed`: the workflow reached its end. The value makes no claim that the work passed.
- `stopped`: either the agent halted the run or the session was archived. The event does not distinguish the two.
- `error`: the run was unable to finish.

The list can grow, so an unfamiliar value means the run ended in some other way.

Only the third shape carries details, nested one level down:

```json
{"type": "error", "error": {"type": "timeout_error", "message": "..."}}
```

The event itself has no top-level `error` field. The `message` is one short sentence written by the server. It contains nothing from the run and can be logged safely.

Four values of `result.error.type` exist today:

| Value | Meaning |
|---|---|
| `timeout_error` | The run's lifetime passed. |
| `thread_limit_error` | The run exceeded its thread limit. |
| `program_error` | The workflow failed. |
| `unknown_error` | The server couldn't continue the run, the run exceeded one of the server's further limits on a workflow, or the session terminated on an unrecoverable error. |

`program_error` covers three cases: the workflow's code failed, it let a failure on one of its threads (or in creating one) end the run, or it broke a rule for workflows that is not a limit. Overrunning a limit is reported under one of the other three types. New error types may appear later; handle one you don't recognize as a generic failure, knowing `result.type` still reads `"error"`.